**Q: How do I apply for Anthropic's free API credits for alignment research? Who do I email?**

Applications to Anthropic's External Researcher Access Program go through a form, not through email. Fill out the application at https://forms.gle/pZYC8f6qYqSKvRWn9 and give details about two things: your team and your research topic. The program is meant for researchers working on AI safety and alignment topics that Anthropic considers high priority, so your description should make clear how your work fits that area. Anthropic evaluates the submitted forms on the first Monday of each month. If your application is not approved, you won't get an individual response.